Before any log line from a Claude Enterprise MCP tunnel leaves your organization, read through it, since sensitive data may be in the logs. With that review done, gather the lines together with the time when the failure happened, the tunnel's ID and domain, and the output from `doctor`, the tunnel client command that runs checks. If you tried a fix and the problem remains, send this set to your Anthropic account team.